"Drafts don't need to compile" is the contract for Step 3 of a six-step migration process, and access to a compiler undermines it. An agent able to compile, the Claude Code Migration Kit argues, begins to optimize for the compiler rather than the migration rulebook, so it plays safe and translates less. A lesser concern is hardware: 64 agents each running an expensive build would overload the machine. For both reasons, the kit's deny rules keep the compiler out of the translation loop.